Adaptive thinking, enabled on the Claude API with `"type": "adaptive"` in the `thinking` parameter, shapes a tool-calling response from `claude-opus-5-6` in a predictable order. The thinking block, which holds the reasoning, comes first when there is one. The tool call comes last, and the response holds no final answer. A thinking block is not guaranteed: `claude-opus-5-6` can skip it when the next step is obvious, so code should not assume that `response.content` opens with one.